# How to apply for free API credits for alignment research

These steps are for researchers who study AI safety or alignment and want free API credits from Anthropic's External Researcher Access Program.

1. **Check the fit.** The program funds use of Anthropic's standard model suite for safety and alignment topics that Anthropic considers high priority. An alignment researcher might qualify, but approval is not guaranteed.

2. **Create a Claude Console account.** This step alone opens API access to the Claude model family, and it takes effect immediately. Contacting Anthropic beforehand is unnecessary, and the account does not depend on the outcome of an application.

3. **Complete the application form.** It is at https://forms.gle/pZYC8f6qYqSKvRWn9. Describe your team and your research topic.

4. **Plan around the review date.** Anthropic evaluates submissions on the first Monday of each month, a schedule that helps it run the program sustainably. A form sent on the day after a review waits for the first Monday of the following month.

5. **Buy credits if the wait is a problem.** A pending application does not stop you from purchasing API credits in the interim, so experiments can begin before the review takes place.

6. **Size the project for the standard award.** When an application succeeds, Anthropic applies $1000 in API credits to the account. A higher quantity may be approved, but only for rare special cases, so $1000 is the figure to use when you estimate how much of the work the award would cover.